`BetaAnalyticsOfficeMetrics` describes Office Agent activity for a single user on a given day, with the metrics broken out by Office product. It belongs to the beta organization Analytics API of the Claude platform. Its counterpart, `BetaAnalyticsOfficeProductMetrics`, also covers a single user and a single day of Office Agent activity, but it is limited to what happened within one Office product.

```
BetaAnalyticsOfficeMetrics object
BetaAnalyticsOfficeProductMetrics object
```